**Questions and answers: operating expenses in the initiating-coverage skill**

The initiating-coverage skill ships in the equity-research plugin of Anthropic's financial-services repository. Its Task 2, Financial Modeling, has Claude model operating expenses in Step 3 and report them on the income statement in Step 4.

*What goes into Total S&M?*

The Sales & Marketing (S&M) template starts with headcount and compensation per head, then lists personnel costs, marketing spend and other costs. Total S&M follows, and a final row shows it as a percentage of revenue.

*Does the G&A schedule include marketing spend too?*

It does not. The General & Administrative (G&A) template has six rows: G&A headcount, G&A compensation per head, G&A personnel costs, G&A other costs, Total G&A and G&A as a percentage of revenue. Of the two templates, only S&M has a line for marketing spend.

*Where do these totals appear on the income statement?*

They appear among operating expenses, where Total R&D (research and development) is listed first, Total S&M second and Total G&A third. The rows read as follows:

```
OPERATING EXPENSES
Total R&D
  % of Revenue
Total S&M
  % of Revenue
Total G&A
  % of Revenue
Depreciation & Amort.

Total Operating Exp.
  % of Revenue
```

*Is depreciation and amortization part of total operating expenses?*

Yes. The template lists it as the fourth item, and it is summed with R&D, S&M and G&A into total operating expenses.

*Which operating expense rows carry a revenue ratio?*

R&D, S&M, G&A and total operating expenses each have a % of Revenue row beneath them. The depreciation and amortization line has none in the template.